**I've been maintaining a spreadsheet of per-case scores by round for my Claude eval, and it keeps falling out of date. Is there something built in?**

The `/claude-api hillclimb` layout has that grid already: `trajectory/scores.tsv`. Each row is a case, each column is a round, and each cell is that case's mean score on the primary metric, which lets you scan a case's history at a glance.

It avoids your spreadsheet's problem because nobody maintains it. The report builder derives it from the rounds' `results.jsonl` files, and the full and lite builders do so identically. The eval runner doesn't write the file, so it can't drift from the recorded results.